**An open session still saving notes after memory is paused**

If a task begun with memory on continues to read or write notes after the user paused memory, the device may be running Claude Desktop on third-party (3P) older than 19.9903.0, where that is allowed. Newer versions apply the pause to all tasks and Chat conversations on the device starting with the next message. From 20.24353.0, even the in-progress turn respects it, apart from a command or upload already started. The pause itself comes from switching off **Use memory in sessions** in **Settings > Your Claude**.